**Where does the regulatory-legal setup skill put my role and connector info in the config?**

The `/regulatory-legal:cold-start-interview` skill, part of the Regulatory Counsel plugin in Anthropic's claude-for-legal GitHub repository, instructs Claude to write three sections immediately after the first section of the plugin's config, following the plugin's template: `## Who's using this`, `## Available integrations` and `## Outputs`. The first two capture your role and your connectors. The `## Outputs` section is handled differently because it already exists. Claude is told to merge into it, and the purpose of that merge is to make the work-product header, the label placed on the plugin's outputs, conditional on the role you gave during setup.